**Q: I need to draft a project plan for our agent deployment. Does Anthropic have a template showing the stages and what each should deliver?**

Anthropic's financial services guide to building autonomous AI agents includes an implementation timeline template with four phases, each paired with an expected outcome:

1. Technical Foundation delivers secure infrastructure meeting compliance requirements.
2. Pilot Development delivers a validated agent with documented performance metrics.
3. Production Readiness delivers an approved agent in production with monitoring.
4. Scaling and Optimization delivers multiple agents supporting business processes.

The template also lists key milestones for each phase. It is separate from the guide's three-phase roadmap, which runs from proving value with a pilot, through expanding strategically, to scaling across the enterprise.